**Test impact analysis: how Anthropic decides which tests to run**

Test impact analysis, also called test selection, means picking the tests relevant to a code change instead of running the whole suite. Sachin Malhotra of Anthropic, writing in September 2026, argues that running every test on every change works up to a point but does not scale, because continuous integration (CI) gates grow increasingly long, expensive and untrustworthy. Coding agents add a second reason. Humans are good at recognizing failures that don't apply to them, while agents need more context and direction, and they self-verify and iterate more effectively when handed a specific set of valid tests.

Anthropic's service is deterministic. It chooses tests for each change based on past performance and package relevance, and it depends on two deterministic components staying in sync. The "listener" records test results from every CI run. The "selector" reads that history and determines which tests run on which opened pull requests (PRs).

When the listener falls behind, the selector works from old information. By Malhotra's account, 20 minutes of lag can leave tens of thousands of test updates unapplied. A bad change that gets merged makes a test fail for everyone else, prompting multiple unnecessary investigations. A dependency that starts flaking produces flaky reds, intermittent failures that block merges. A fixed or newly added test won't run until the listener catches up, which risks a regression.

The first version of the service, v0, had a structural limit. Keeping a running history per test meant a single writer had to apply the results, so everything ran as one process, and that design prevented horizontal sharding, the splitting of work across parallel workers.